**Saving what the agent said to a transcript. Does `AgentMessage` have one text field? Rust, Claude Managed Agents.**

It has a `content` list instead. Each item is a `BetaManagedAgentsAgentMessageContentBlock`, and the agent's words are in the `text` field of every `Text` variant. Loop over the list and pick those blocks out with `if let`. This example for the Managed Agents beta writes each one to standard output:

```rust
use anthropic::types::beta::sessions::events::{
    BetaManagedAgentsAgentMessageContentBlock as Block,
    BetaManagedAgentsStreamSessionEvents as Event,
};

if let Event::AgentMessage(message) = event {
    for block in message.content {
        if let Block::Text(block) = block {
            println!("{}", block.text);
        }
    }
}
```

The `event` value comes from `stream.try_next().await?` on the session's event stream. Replace `println!` with your transcript writer.